When Claude Code is opened from the Claude Desktop app but executes on another machine, the managed settings file that counts is the one on the remote host. An administrator restricting models with the `availableModels` allowlist should keep ranking in mind, since a higher-ranked managed source (server-managed settings are one example) can take priority over that file. The Desktop Code tab calls these remote-host sessions SSH sessions.